`content_block_stop` decides what a streaming client does with a tool call from Claude Opus 5.6. A call that never gets this event is unfinished, so the client discards it without running it or sending it back. Such a stream can end with an `error` event. Streams of structured outputs or strict tool use on this model also deliver output in larger pieces, with up to 30 seconds between events, so short idle timeouts should be raised.